"Checked, nothing wrong" is a verdict that skills in the claude-for-manufacturing plugin may not give to a record when another record shows that its missing activity did take place. The plugin's consolidated dataset contract makes such a record an exception, worded as "one-sided, contradicted by" whichever record supplies the evidence. A consuming skill recognizes the situation from one column on the row, which holds that reference on class 6 mismatches and is null otherwise: `contradicted_by`.